Pay, health, and performance details about an individual do not belong among the files of a Claude project that colleagues can access, because every member is able to open those files. Chats behave differently and stay hidden from other members until their owner shares them. This is how a shared project works on Claude's Team and Enterprise plans, where sharing lets a whole People team rely on one handbook and one set of rules.